**`forceLoginOrgUUID` on Windows**

On Windows, `forceLoginOrgUUID`, the key that limits standard Claude Desktop sign-in to an organization, is stored in the registry as a String value (`REG_SZ`). Put it in the same hive as the other keys of the managed profile. The hive matters because Claude Desktop ignores user policy in `HKCU` whenever machine policy in `HKLM` holds any value, so a key placed in `HKCU` has no effect if the profile's other keys are in `HKLM`.